Normal Messages API requests and a second Message Batch are the two ways to retry refused Claude batch requests on another model. A refused request is one whose result carries the stop reason `refusal`. The second batch runs asynchronously, like the first one. Normal requests avoid waiting for a batch, which makes them a good match when the refusals are few.